**Q: My script for Claude API telemetry destinations still sends `anthropic-beta: telemetry-destinations-2026-08-11`. Is it about to break now that the feature is stable?**

It still works. Telemetry destinations are the records that tell the Claude API which OTLP endpoint should receive your OpenTelemetry spans. Requests to that API carrying `anthropic-beta: telemetry-destinations-2026-08-11` continue to succeed, and the same holds for requests from SDK and CLI versions that were released during the beta. With the header present, responses use the beta's field names, such as `delivery_health.last_error`.

To migrate, drop the header and update your parsing code at the same time, because responses without it use the new names, for example `delivery_health.traces.last_error`.